# Reading an agent definition: why no server address appears

Look at this Python call, which creates a Claude Managed Agents (beta) agent for an internal MCP (Model Context Protocol) server. `listed.tools` holds the tools that the server reported.

```python
agent = await client.beta.agents.create(
    name="Internal tools agent",
    model="claude-opus-5-6",
    tools=[
        {
            "type": "agent_toolset_20260401",
            "configs": [
                {"name": "web_search", "enabled": False},
                {"name": "web_fetch", "enabled": False},
            ],
        },
        *[
            {
                "type": "custom",
                "name": tool.name,
                "description": tool.description or tool.name,
                "input_schema": cast(Any, tool.inputSchema),
            }
            for tool in listed.tools
        ],
    ],
)
```

The first entry is the built-in toolset, with web search and web fetch turned off through `configs`. After it comes one `custom` entry for each MCP tool, of type `BetaManagedAgentsCustomToolParams`. The MCP `name`, `description` and `inputSchema` fill `name`, `description` and `input_schema`. An undescribed tool borrows its own name as the description, and `cast(Any, ...)` forwards the schema as is. One thing is missing and must be added to each custom entry: a `permission_policy`, without which the tool defaults to `always_allow`.

The definition contains no URL for the server because Anthropic does not make the connection in this design. Your self-hosted worker is the MCP client, reaching the server from inside your sandbox, so the server needs no inbound access from beyond your network. The MCP connector works the other way around: Anthropic connects, and the server must present an HTTP endpoint reachable directly or through an MCP tunnel. Wrapping is the fit when only your network can reach the server.

Anthropic does receive these declared definitions. At runtime it also receives each call's input and the result your worker posts back.